**We set `inference.provider` to `gateway` on self-hosted Managed Agents, and risk detection now reports "Last check couldn't start". I figured it's a temporary glitch that a retry would fix. Isn't it?**

No, that message points to configuration. "Last check couldn't start" appears when the server's own setup stopped the check, and having `inference.provider` set to `gateway` is one such cause. The server log records the reason, so read it to confirm what applied in your case, and then compare your setup with the availability details for risk detection.

The wording on the page depends on history. If an earlier check had completed on this server, the same situation would be labeled **Failed** instead.